**`tools/list` on a server that also serves skills**

`tools/list` returns an MCP server's tools, and it still reaches Claude chats and Claude Code setups that are unable to load skills through the MCP Skills extension. For that reason, a tool that does the same job as one of the server's skills should stay in `tools/list`. The server should also accept calls to that tool even when the request declares the Skills extension, `io.modelcontextprotocol/skills`.